Claude's Google Workspace connectors require the user to authenticate directly with a Google account before use. Claude can then access only the Gmail, Calendar, and Drive data of that connected account. It mirrors the user's existing permissions, and existing Google sharing permissions apply to files. Access happens only when the user explicitly asks a question or requests an action that requires the data, and Claude retrieves the minimum information needed.